**Q: Zoom Contact Center Smart Embed: login popup completes, embed gets no session. What to check?**

For Smart Embed login and origin problems, the Contact Center reference in the Zoom plugin (a partner-built Claude plugin in Anthropic's knowledge-work-plugins repository) advises four steps:

- Verify that the allowed domain configuration exactly matches the production origin.
- Validate your `origin` usage and your assumptions about the `postMessage` contract.
- Check iframe, sandbox and CSP restrictions in hosted environments.
- Reproduce the issue on a minimal page that holds only the embed, which isolates interference from your application layer.

The same steps cover the related case in which a hosted environment fails while a local HTML test works.